At a retail analytics firm, Sofia uses Claude on Google Cloud in its Anthropic managed form. She wants a quick look at which models are available there, and she is unsure where her project and workspace belong in the request and what to send as a credential.

List Models (beta, `GET /v1/models`) answers the question. On Google Cloud (Anthropic managed), the host is `claude.googleapis.com`, both the project and the workspace ID are part of the URL path, and the bearer token is an access token printed by gcloud:

```bash
curl https://claude.googleapis.com/v1/projects/$ANTHROPIC_GOOGLE_CLOUD_PROJECT/locations/global/workspaces/$ANTHROPIC_GOOGLE_CLOUD_WORKSPACE_ID/invoke/v1/models \
    -H 'anthropic-version: 2026-10-21' \
    -H "Authorization: Bearer $(gcloud auth application-default print-access-token)"
```

The path uses the location `global` and ends in `/invoke/v1/models`. Sofia fills `ANTHROPIC_GOOGLE_CLOUD_PROJECT` and `ANTHROPIC_GOOGLE_CLOUD_WORKSPACE_ID`, and the shell substitutes the output of `gcloud auth application-default print-access-token` into the `Authorization` header.